An object whose `id` starts with `pluginver_` and whose `type` is `"plugin_version"` describes one version of a Plugin. Part of a sample looks like this:

```json
{
  "id": "pluginver_01KaZmQpRsTuVwXyZ2b4c6d8",
  "display_name": "Code Review Helper",
  "manifest_version": "1.2.0",
  "plugin_id": "plugin_01JyHfbRkZvD1gW7oTqXc3Ne",
  "reach": "contained",
  "type": "plugin_version"
}
```

The full sample also carries `description`, `release_notes`, `created_at`, `created_by`, `components` and `content_scan`. Such an object is a PluginVersion. The Claude Plugins API's List Plugin Versions endpoint, for Claude Enterprise organizations without HIPAA readiness enabled, delivers these in its `data` array beside `next_page`.